**Q: I want Claude Code to hook into things outside my terminal, but I keep seeing different options. What are they?**

Claude Code has five features for this, and each suits a different kind of work:

- **Channels** (research preview) push messages from non-Claude sources into your already-running local session.
- **Cloud sessions** run tasks in a fresh cloud sandbox cloned from GitHub, for self-contained async work.
- **Claude Tag** spawns a cloud session from an `@Claude` mention in a channel or thread.
- **A standard MCP server** gives Claude on-demand access to read or query a system.
- **Remote Control** lets you drive your local session from claude.ai or the Claude mobile app.

To choose, ask where the work should run (your machine or the cloud) and what starts it.